Farida's help-desk agent looks up tickets through a custom tool her team wrote, named `lookup_ticket`. Old tickets are full of dead links, and the agent wastes time trying to open them.

Managed Agents handles this in the `web_fetch` override, where `url_sources.client_tool_results` sets which custom tools' results contribute fetchable URLs. It accepts "all" (the default), "none", or an `only` or `except` list. The strings "all" and "none" are shorthand for `{"type": "all"}` and `{"type": "none"}`. An `except` list leaves out just the ticket tool:

```json
{
  "name": "web_fetch",
  "url_sources": {
    "client_tool_results": {
      "type": "except",
      "tools": [{"type": "tool_reference", "name": "lookup_ticket"}]
    }
  }
}
```

Each listed name must be a custom tool in the same `tools` array. The override goes in the `configs` of `agent_toolset_20260401`, sent to the Claude API's beta `POST /v1/agents` endpoint with `managed-agents-2026-04-01` in the `anthropic-beta` header.